The office manager of a small architecture practice configures Claude Desktop on third-party (3P) himself and avoids JSON. He wants Claude to stop opening web pages during coding work but carry on doing so in ordinary chats. The in-app configuration window handles this with a menu. Under **Disabled built-in tools**, the row for `WebSearch` or `WebFetch` offers **Everywhere**, **Claude only**, and **Code only**. He picks **Code only** on the `WebFetch` row, which removes Web Fetch from Code sessions and keeps it in the Claude tab.

The window also adds `mcp__none__none` where the list needs it. That plain name matches no tool and keeps versions before 19.9903.0 from turning off every built-in tool. Those versions skip a per-part removal, and such a removal of `WebFetch` has no effect while Web Fetch is routed through the organization's own MCP server.